**Handling `schema_enforcement_failed`**

`schema_enforcement_failed` calls for two actions from a Claude API client: discard the response, and leave every tool call in it unexecuted. The stop reason is rare. On models later than Claude 5.5 it can appear after a strict tool call (a call to a tool with `strict: true`) that doesn't match its schema or that names a client tool missing from the request. It is also one of the ways a stream can end after an unfinished strict call.